A legal operations manager asks for a timeline of a vendor dispute without saying what kind, then wonders what he will receive and where on disk to look for it.

With the chronology skill of the litigation-legal plugin in Anthropic's claude-for-legal repository, the default output is the working chronology. It is complete, tagged for significance and annotated, and it serves as the reference document that counsel works from. It is written here, where `[slug]` identifies the matter:

```
~/.claude/plugins/config/claude-for-legal/litigation-legal/matters/[slug]/chronology.md
```

Two other variants exist, and both are produced only on request: a statement-of-facts chronology, which is the skeleton for a brief's fact section, and a witness-specific chronology, which feeds witness prep. The skill's argument hint shows how to choose:

```
[slug] [--format=working|sof|witness-[name]]
```

Because he named no format, he gets the working version.